**Q: A verbose reply from my Claude agent gets billed once, when it's generated. After that it's sunk cost, right?**

In an agent loop, where Claude works through a task over many turns, the charges keep coming. Every token the model writes is sent back as input on each later turn. If your agent produces a long recap at turn 3 of a 20-turn run, you pay for it first as output and then again as input on each of the 17 turns that follow. That first charge is the steep one, since output costs five times input on models such as Claude Sonnet 5.5 and Claude Opus 5.5. Write your prompt to request the answer that someone will read, rather than one that looks thorough.